`Cannot add MCP server to scope: managed` is the error Claude Code gives when asked to add an MCP (Model Context Protocol) server to the managed scope, which it refuses to do. A related error, `Cannot add MCP server: your organization's managed settings allow only MCP servers that plugins provide`, appears when the organization's managed settings restrict MCP servers to those supplied by plugins.